`slack_grid_channel` is among the settings levels that the `anthropic_beta_claude_tag_slack_workspaces` data source, part of the Anthropic Terraform provider, can name as the origin of a setting's value. Under `items.sources.environment_id`, `items.sources.guest_policy` and `items.sources.instructions` it contains exactly one read-only nested attribute, `slack`. That attribute holds Slack's own identifiers for the channel under another workspace.

```
items.sources.environment_id.slack_grid_channel.slack
items.sources.guest_policy.slack_grid_channel.slack
items.sources.instructions.slack_grid_channel.slack
```